An organization's Activity Feed serves as the audit trail for Inference hooks, the Claude Enterprise feature in which an AI security server you choose returns allow or deny verdicts before Claude processes a request. Four kinds of activity are written to it: changes to the configuration, denials, trips of the circuit breaker, and requests that proceeded uninspected because no verdict could be obtained. That fourth kind is recorded only while **Enforce verdicts** is on and **Mode** is **Allow the request**. Every denial record carries identifiers for joining it to the matching record in your own system.